**I inherited a service that runs on Claude Opus 4.7. Is this an emergency, or can it wait until next sprint?**

It isn't an emergency. Claude Opus 4.7 has the status "Active (legacy)", so it remains available and your service can keep calling it. The model was released on April 16, 2026, and its retirement will come not sooner than April 16, 2027. Read that second date as the earliest possible retirement, because it doesn't fix the exact day.

A migration task still belongs in your backlog. Claude Opus 5.6 is the current Opus model, and developers who use Claude Opus 4.7 should consider migrating to it. Anthropic publishes a migration guide that covers what changes when you move from Claude Opus 4.7 to Claude Opus 5.6.